SEP-2596, titled Specification Feature Lifecycle and Deprecation Policy, is a Final Process SEP created on 2026-04-17 that gives individual Model Context Protocol (MCP) features their own states: Active, Deprecated and Removed. It does so because the Draft, Current and Final states in the MCP versioning guide apply to whole specification revisions and describe a document's editorial maturity. A revision can be Current while one of its messages or fields is already on its way out, and the revision state gives no sign of that.